A legal operations manager at a logistics firm watches her supervising attorney finish a modest collection letter and decide that it is too minor for the litigation portfolio. She wonders where the letter's paper trail will live if no tracked file is opened.

The `/demand-draft` skill of the litigation-legal plugin, published in Anthropic's claude-for-legal GitHub repository, covers this case. It ends by offering to create a tracked matter, and if the user declines, it tells Claude to update the demand intake to:

```
status: drafted
```

The status later changes to `sent`, but only when the user confirms that the letter went out. No entry is added to the matter log. The record stays solely in this folder:

```
~/.claude/plugins/config/claude-for-legal/litigation-legal/demand-letters/
```

That folder holds a subfolder per demand containing the intake, the `.docx` draft and the post-send checklist, so she looks there.